**Q: My Agent Skill's output must have the same layout every time. How should I word the template?**

Introduce it with firm language and spell out the whole structure. This strict form of the template pattern (supplying an output template inside the Skill) suits fixed requirements such as API responses or data formats:

````markdown
ALWAYS use this exact template structure:

```markdown
# [Analysis Title]

## Executive summary
[One-paragraph overview of key findings]

## Key findings
- Finding 1 with supporting data
- Finding 2 with supporting data
- Finding 3 with supporting data

## Recommendations
1. Specific actionable recommendation
2. Specific actionable recommendation
```
````

The opening line tells Claude that the layout is mandatory, and the full skeleton shows each heading, its order and what belongs beneath it.